**Do I have to re-explain everything each time I run a task in the same Cowork project? And if it does remember, will my marketing project pick up stuff from my budgeting project?**

Memory is enabled for projects in Claude Cowork, so Claude can remember context from tasks you've run in a project and apply it to future tasks in that same project. What Claude learns in one project doesn't carry over to other projects, so what it learns in your budgeting project won't carry over to your marketing project.

Chats are handled differently from other projects: a Cowork project does share memory with your chats outside of projects. To keep a project's memory separate, turn off "Use account memory" under Memory on the project's page.